The SKILL.md file of the analyzing-financial-statements skill, a custom skill for Claude in Anthropic's claude-cookbooks repository, opens with frontmatter, a block of fields set between two `---` lines. The block holds two fields: `name`, which gives the skill's identifier, and `description`, which states in one sentence what the skill does.

```yaml
---
name: analyzing-financial-statements
description: This skill calculates key financial ratios and metrics from financial statement data for investment analysis
---
```